Listeners browse a public radio station's archive through a Claude API assistant, and its developer filed two complaints as one bug. Requests for a transcript trigger the audio-clip function, and the function for finding a host's past shows never runs at all. These are separate tool-use problems.

Calling one tool when another was wanted likely stems from ambiguous descriptions. Sharpen them so that the tools differ by when to use them and not only by what they do: the transcript tool is for listeners who want to read or quote, the clip tool for those who want to listen.

A tool that is never called likely has a name collision or an overly generic schema. Check the tool list for duplicate names, and add `input_examples` to the host-search tool to make its intended use concrete.